A release engineer for a grocery delivery app records a checksum-style identifier for every package that reaches the Kubernetes cluster. Next in line is the package that connects Claude to the warehouse tools, and so far his notes contain only its version number.

That package is the Helm chart for MCP tunnels in Claude Enterprise. Anthropic publishes a digest, a `sha256:` identifier, for each component of a release. In release 3.0.0 the chart is named `tunnel`, its version is `3.0.0`, and its digest is:

```text
sha256:0a37c8cdadc366611c92db24d0c13bb616484d036acf7454b1d275fe9d92aa17
```

This value belongs to the chart alone. The proxy image `tunnel-gateway` and the tunnel client image `tunnel-client` each have a different digest. He can add the chart digest to his record, and he should verify the release before he deploys it.